**Logs look fine, but how do I confirm that Claude can really reach my server through the tunnel?**

Ask Claude to use the sample server's tool. In the quickstart for MCP tunnels on Claude Platform (research preview), the sample MCP server exposes a tool named `hello` that greets someone by name. Create a Claude Console session with your tunnel attached, **Subdomain** set to `echo` and **Path** set to `mcp`, and send this message:

> Use the hello tool to greet tunnel.

Success appears in the session as a tool call followed by its result. Once you see both, the tunnel is verified end to end.